**`connect --elicit off` for mcpdo load runs**

`connect --elicit off` keeps an MCP server from sending elicitation requests, in which the server asks for an answer during a call, on an mcpdo connection. It matters for MCP Inspector load testing because nothing can be answered while `mcpdo tools/call --load` is running. Any elicitation the server does send during the run is cancelled, request by request.